**Q: Before I rely on it: where does Claude Duet fall short?**

Anthropic names a few weak points in Claude Duet, its proactive agent app designed around Claude Opus 5.5. It still might misread a thread, and it might misjudge how urgent something is. Its core functionality was built around work, so it isn't quite as strong at personal errands, with booking tickets as Anthropic's example. You have a way to step in when something looks wrong. Claude Duet works in its own browser, which you can watch while it runs, and you can take over at any time.